**`io.modelcontextprotocol/logLevel`**

`"io.modelcontextprotocol/logLevel"` is the key that a Model Context Protocol (MCP) client sets in a request's `_meta` to opt in to log messages from the server. In protocol version 2026-07-28, those messages arrive as `notifications/message` notifications, whose schema type is `LoggingMessageNotification`. That logging notification is deprecated as of the same version, 2026-07-28, and it stays in the specification for at least twelve months.